**I have a corpus of about 700k words that fits in Claude Opus 4.6's 1M context. Newer Claude models also list 1M tokens, so it'll fit there too, yes?**

Probably not, because the tokenizer changed. The current Claude tokenizer was introduced with Claude Opus 4.7, and on it 1M tokens corresponds to roughly 555k words, or 2.5M Unicode characters. Models that came before Claude Opus 4.7, Claude Opus 4.6 among them, fit about 750k words into 1M tokens.

Identical text therefore consumes more tokens on the current tokenizer. Your 700k words sit under the approximate 750k capacity of Claude Opus 4.6 but above the approximate 555k of a 1M window on the current tokenizer. Both word counts are rough estimates, so leave some margin when sizing inputs.